Imagine sandbox code that calls the Claude API with another organization's key, and a developer who considers pasting in one of their own. Calls made with the new credential would not be subject to the agent's budget, its approvals or its tool settings. That holds for an access token as much as for an API key. For this reason, a migration of a Claude Managed Agents (beta) `limited` sandbox must not swap another organization's key for a credential from the session's organization, meaning the organization that runs the session.